**Q: I assumed the Couchbase plugin for Claude is just a remotely hosted connector with nothing else bundled. Is that right?**

No, on both counts. The plugin's listing in the Claude marketplace marks the included Couchbase MCP server, the component that connects to a live Couchbase cluster, as "Runs on your computer." The plugin also bundles four skills alongside that server:

- `couchbase-data-modeling` designs document models and picks access patterns.
- `couchbase-mcp-setup` guides a user through configuring the Couchbase MCP server.
- `couchbase-natural-language-querying` turns plain-English data questions into read-only SQL++ queries and runs them.
- `couchbase-query-optimizer` diagnoses and tunes slow SQL++ / N1QL queries.

In total, the plugin consists of one locally running MCP server and four skills.